**Do I have to run the weather report if I adopt Anthropic's On-Call Kit? I assumed every routine was mandatory.**

No. The On-Call Kit (GitHub repository anthropics/oncall-kit) lists its paste-ready standing instructions for Claude, called routines, in `templates/routines.md`. Routine 6, the weather report, is marked opt-in there. Its heading reads "Weather report (opt-in — read the cost paragraph first)", so you are expected to read the file's cost paragraph before pasting it into your channel.

That paragraph estimates weather at about 2–5k tokens per full cycle and about 0.3k per early exit. The kit calls these order-of-magnitude figures that depend on your model and stack, and it tells you to measure during your pilot.